A language-tutoring startup wants its finance spreadsheet to show dollars spent on Claude. Its developer has been multiplying token counts by prices typed in by hand, and web searches keep getting missed.

For a Claude Console organization, the cost endpoint `/v1/organizations/cost_report` returns the costs directly. It gives service-level breakdowns that cover token usage, web search, and code execution. The endpoint belongs to the Usage and Cost API, which is legacy; new integrations are directed to the Usage and Cost Analytics API (beta).

Watch the unit when loading the spreadsheet. Every cost is in USD, but it arrives as a decimal string in the lowest unit, cents. The developer must parse the string as a number and divide by 100 to get dollars, so a value of "250" means $2.50.